**Claude Tag Bundles and a channel's timestamp**

A Claude Tag Bundle can be attached to a Slack channel or detached from it, and neither action by itself moves the channel's `updated_at`, the field that records when the channel last changed. An unchanged timestamp therefore doesn't show that attachments are the same as before. To follow them, see where the Bundle is attached. This applies to the Claude Tag API, which is in beta and open to Claude Enterprise organizations only.